Botanical Garden, a theme of the theme-factory skill in Anthropic's anthropics/skills GitHub repository, specifies two typefaces in its typography settings. Headers are set in DejaVu Serif Bold, and body text is set in DejaVu Sans. The theme pairs these fonts with its garden-inspired color palette, which is intended for lively presentations.